**Reading the two blocks of the answer-returning call**

Hiro is building a trace viewer that draws every block an agent emits. For queries that request schema-shaped JSON, he sees a block containing a full object, followed by a one-line confirmation, and he needs to know how to label them.

Both come from structured outputs in the Claude Agent SDK. With `outputFormat` (TypeScript) or `output_format` (Python) set, Claude Code adds a `StructuredOutput` tool, and each call to it arrives as two blocks:

- A `tool_use` block named `StructuredOutput`. Its input is the object the agent produced for the schema.
- A `tool_result` block reading `Structured output provided successfully`.

If the object doesn't match the schema, the `tool_result` carries `is_error: true` instead. Hiro pairs the blocks by matching the result's `tool_use_id` to the call's `id`. For the validated data itself, his viewer uses `structured_output` on the result message.